**Keeping company services off outside Claude accounts**

*Q: Can we stop staff from connecting our company's services to a Claude account that isn't part of our organization? We're on Enterprise.*

You can. On Enterprise plans, Owners and Primary Owners are able to prevent services on their verified domains from being connected to Claude accounts outside the organization.

Note the conditions. The control is an Enterprise plan feature, it is in the hands of Owners and Primary Owners, and it covers services on domains that your organization has verified. It applies to connectors, the links that let Claude access apps and services, retrieve data and act in them. For details, see the Claude Help Center article on restricting verified-domain connectors to your enterprise.